Tomasz handles the accounts at a veterinary group and opens Claude's admin area once a month. This time the long list of links he remembers has been replaced by a few short headings. He worries that pages have been taken away from him, or that junior staff can now see things they couldn't before.

Neither has happened. In the new Organization settings menu on Claude Team and Enterprise plans, pages are grouped under sections, and selecting a section's name shows the pages inside it. Tomasz selects Spend, for example, and its pages appear. As for access, each person sees only the pages they had before the menu changed. A junior colleague gains no extra pages from the redesign, and permissions are unchanged.